**Q: Will the lead-finder skill in Anthropic's Small Business plugin just hand me a number for each company?**

It isn't supposed to. The skill tells Claude to show each lead's rank and the reason for it rather than the arithmetic, because owners want to know why a company ranks where it does, not see a weighted formula. Its illustrative bad entry is only `Ridgeline Property Group — score 8.4`. The good version reads:

```
3. Ridgeline Property Group — 6 buildings, 18 miles out.
   Filed a permit for a 7th on Mar 14. Their current HVAC vendor has
   three 2-star reviews this quarter. Contact: Dana Whitfield, Facilities
   Director, direct line verified.
```

That entry gives the rank, company size and distance, a dated trigger, the current vendor's poor reviews and a named, verified contact.